**Q: I assumed every Claude integration has to be hosted somewhere. If I ship an `.mcpb` extension for Claude Desktop, where do I deploy the server so it can see files on my users' laptops?**

You don't deploy it anywhere. An MCP Bundle (`.mcpb`) carries its MCP server inside the archive, and once Claude Desktop installs the bundle, that server runs on each user's own machine. It communicates over the stdio transport, meaning standard input and output.

Running locally is what gives it reach: the server can get to local files, to tools installed on that computer, and to systems behind the user's firewall, all without cloud infrastructure. Hosting applies to the other option, a remote connector, which runs on your servers over HTTPS.